**Giving every user the same SSH connections in Code**

Administrators of Claude Desktop on 3P (third-party) can place ready-made SSH connections in the environment menu of Code for all users. People may pick them and may create additional connections, but in Code the provided ones are neither editable nor removable. Providing a connection does not bypass `sshHostAllowlist`: each is tested against that host list, and none appear while it permits no host. The array of objects that defines them, available from version 2.42304.0, is `sshConfigs`.